**`claude agents` and the bypass permissions warning**

`claude agents`, a Claude Code command, looks in `~/.claude/settings.json` for `skipDangerousModePermissionPrompt`, the key recording that you accepted the warning for `bypassPermissions` mode. It does not count that key when it is set in `.claude/settings.local.json` or in a file passed with `--settings`. Interactive sessions do count those two locations as acceptance, so `claude agents` can show a warning that they skip. Check both places if the behavior differs. Whether or not the key turns up there, accepting the warning writes it to `~/.claude/settings.json`.